A server address from the company's Infor administrator is what a user needs before making one of the Claude for Manufacturing plugin's supported connections. With that address in hand, the user goes to Claude's connector settings and adds the company's MCP server as a custom connector. Once connected, the plugin reads from the server and does nothing more with it. This is the documented procedure in `known-systems.md` for Infor M3.